Mixing GPL-2.0-only code with Apache-2.0 code is, historically, a known incompatibility, and any project that combines MPL, EPL and GPL licenses needs a careful check as well. That guidance on incompatible combinations comes from `/oss-review`, the open source license compliance skill in Anthropic's claude-for-legal ip-legal plugin, which directs Claude to surface such combinations near the top of the memo it drafts for attorney review.